**Are webhooks a platform-wide thing?**

*Just getting oriented. I saw a Webhooks page in the Claude Console and figured any Claude call, anywhere Claude is offered, could ping my server. True?*

The listed support is narrower than that. These webhooks belong to Claude Managed Agents, which is the only API listed for them. They report events on Managed Agents resources, for example `session.status_idled` when an agent is awaiting input or `memory_store.created` when a memory store is created.

Two platforms are listed as supporting them: the Claude API and Claude Platform on AWS. On each, Managed Agents is in beta for all models, and the required beta header is `managed-agents-2026-04-01`. No other platform or API appears in the supported list.